The Compliance API's Security posture endpoint is affected by one property of the Security posture page in claude.ai and unaffected by another. It depends on whether the page is on: while the page is turned off, the endpoint returns 404 for that organization. Which members may open the page makes no difference, since the Compliance API performs no check of any member's page access when answering a call. Settings such as **Can view** and **Can manage** govern the page, not those calls.